**Making sure a stopped turn never picks up again**

While cleaning up after an unpause on a self-hosted Claude Managed Agents server, you may find an `idle` session that stopped only because it reached its budget. A later increase or removal of that budget can set the turn going again. To close that possibility, save a copy of the session's files first, since `/workspace` can be lost and the step has no undo. Then archive the session, which works without pausing the agent another time.